A student working through a ticket-sorting project on a VoyageAI account with no credit card finds that rerunning her tests repeats dozens of embedding requests. VoyageAI limits accounts without an associated credit card to 3 RPM (requests per minute). The Claude Cookbook guide "Classification with Claude" deals with that limit through a cache: its Python `VectorDB` class keeps each query's embedding in a dict named `query_cache` and reuses it.

```python
if query in self.query_cache:
    query_embedding = self.query_cache[query]
else:
    query_embedding = self.client.embed([query], model="voyage-2").embeddings[0]
    self.query_cache[query] = query_embedding
```

The ticket text is the key. A ticket that was searched before needs no new VoyageAI request, so she can rerun her Claude prompts on the same tickets. A ticket that is not in the cache still calls `voyage-2` and is subject to the limit.